`order_by=updated_at` on `GET /v1/compliance/apps/sessions/remote` lets a Claude Compliance API client poll for cloud-run sessions with new activity. It requires a lower bound, either `updated_at.gte` or `updated_at.gt`, and the only other filter it permits is `organization_ids[]`. A request that breaks these rules gets a 400 `invalid_request_error`:

```text
order_by=updated_at requires updated_at.gte or updated_at.gt, and allows no other filter except organization_ids[].
```